**A research request that stops before its answer**

A developer asks Claude through the Messages API to research a topic with web search, and the response arrives with the work unfinished. One cause is the cap on the sampling loop that runs server tools on the API side, which by default allows 10 iterations per request. A response that stopped at this cap carries the value `pause_turn` in its `stop_reason` field, the field that explains why generation ended.